To confirm which tier and which inference speed mode a Claude beta Messages API request ran under, a developer checks two values in its usage data. The tier is one of `"standard"`, `"priority"` or `"batch"`, or null. The inference speed mode is `"standard"`, `"fast"` or null. Since `"standard"` is valid for both, the field name tells them apart: in `BetaUsage`, the mode is reported in `speed` and the tier in `service_tier`.

```
speed: "standard" or "fast" or null
service_tier: "standard" or "priority" or "batch" or null
```